**`mcp__github_inline_comment__create_inline_comment` in `claude_args`**

`mcp__github_inline_comment__create_inline_comment` is the MCP tool used for inline pull request comments in the Claude Code GitHub Action. The action starts the MCP server that posts those comments only when `--allowedTools` in `claude_args` names this tool. The code-review skill lists the same tool in its own `allowed-tools` frontmatter, but that listing does not start the server, so the workflow line has to stay.

```yaml
claude_args: '--allowedTools "mcp__github_inline_comment__create_inline_comment"'
```